Live maps, place search, routing and current location data are the means by which agents and apps can understand the physical world, according to Mapbox. The company calls what it supplies "location infrastructure for AI" and says that it lets people build such agents and apps. Mapbox makes this claim on its Claude marketplace page, which presents the Mapbox connector for Claude.